An instructional coach at a middle school has a projector booked for Thursday's staff meeting and nothing to put on it. He has been asked to walk colleagues through AI Fluency and dreads spending his evenings designing slides from a blank presentation.

He can use the deck from the Train the Trainer kit in Claude Academy's course "AI Fluency for pK-12: Train the Trainer." The deck is the full workshop for pK-12 educators, laid out slide by slide and ready to project. It is one of three pieces in the kit, alongside the facilitator guide and the learner workbook. To present it, he opens the lesson named "Deck and facilitator guide" and clicks through the slides in front of the room.